**Single Sign-On and Organization Accounts (Specialized Access)**

Single Sign-On and Organization Accounts is the sign-in rule for Specialized Access in Anthropic's Cyber Verification Program. It requires Approved Users, the people approved to use the grant, to sign in with identities on the customer's own domain that are federated through the customer's single sign-on. Personal, webmail, and non-federated accounts are not permitted. The matching rule for Red Team Access, called Organization Accounts, asks for accounts on the customer's domain but does not list single sign-on federation.